**Q: I'm new to this. One of our admins is already an Owner in Claude Enterprise, and I want to move her onto a custom role that has Owner access. Does the order of steps matter?**

It does, and Anthropic's advice is to add her to the group first and change her role second. Owner access, the beta setting announced on October 20, 2026, gives a custom role an Owner's admin permissions, and people receive those permissions through the role's groups. It applies to members whose role is set to Custom. Put the existing Owner in a group of the role that has Owner access turned on, and then set her role to Custom. From that point she has full admin access under the rest of that role's limits on models, connectors, and features.